When several Claude or Claude Console organizations are joined to one parent organization, an admin may want each user placed only in the organizations where that user's Identity Provider (IdP) group has been added. The setup that does this also assigns the right role, passes role and seat type changes along automatically as group membership shifts, and removes a user once group access is revoked. It is SCIM directory sync with group mappings enabled, unavailable on Team plans and on Console organizations joined to a Team plan's parent organization.